**Exporting a P&L to CSV for the tax-season-organizer skill: same menu path in QuickBooks, Xero and Zoho Books?**

Nearly. The tax-season-organizer skill, part of Anthropic's small-business plugin, lists a P&L (profit and loss) export path for each ledger in its CSV fallback, which applies when a connector is unavailable:

- QuickBooks: Reports → Profit & Loss → Export
- Xero: Reports → Profit and Loss → Export
- Zoho Books: Reports → Profit and Loss → Export

All three start at Reports and end at Export. Xero and Zoho Books share an identical path, while QuickBooks writes the report name with an ampersand, as "Profit & Loss". The skill has Claude ask the user to export the report as CSV.